**Q: Quick one: on `vertex`, how does a self-hosted Claude Managed Agents server know which Google Cloud project to call in?**

Either you tell it or the credential does. The `inference.project_id` setting, with the environment variable `CMA_INFERENCE__PROJECT_ID`, names the Google Cloud project that the model calls are made in. It has no default, and it is required unless the Google credential that the server uses names a project itself. When the credential names one, you can leave the setting out.

Only the `vertex` value of `inference.provider` uses this setting. That provider separately requires `inference.region`, the location in Google Cloud's Agent Platform, whether or not the credential names a project.